**Forum answer: "`parse()` breaks as soon as I add web search"**

> My Python script gets event listings as JSON from Claude Opus 5.6 through `client.messages.parse()`. It worked until I added web search. I also want source citations. What changed?

The method and the tool don't fit together. Web search is a server tool, and in both the Python and TypeScript SDKs `messages.parse()` reads the **first** `text` block of the response. With Claude API structured outputs, the JSON is read from the **last** `text` block. For requests with server tools, switch to `messages.create()`, pass the schema in `output_config.format`, confirm that `stop_reason` is `end_turn`, and parse the last `text` block yourself:

```python
if response.stop_reason == "end_turn":
    last = [b for b in response.content if b.type == "text"][-1]
    events = json.loads(last.text)["events"]
```

Citations won't be available on this request. Enabling the Citations feature together with structured outputs returns a 400 error. Web search itself works with structured outputs on Claude Opus 5.6 and Claude Sonnet 5.6, but the JSON that comes back carries no citations.

You can keep `messages.parse()` for your calls without server tools, where it is the recommended method because it validates the response against your schema. Prepare for two outcomes there. It raises an error when the JSON is cut short, and `parsed_output` is null when `content` is empty. Both states can occur in a response with `stop_reason: "schema_enforcement_failed"`, which these two models return when the output never matches the schema.